In the `capacity-plan` skill of Anthropic's Operations plugin (knowledge-work-plugins repository), two of the three planning dimensions concern money and schedule. Budget covers operating budget by category, project-specific budgets, variance tracking and forecast vs. actual. Time covers project timelines and dependencies, critical path analysis, buffer and contingency planning, and deadline management. The remaining dimension is People.